**Does Anthropic's knowledge-work-plugins repo have anything on live captions in a Zoom app for Windows? I'd like code to start from.**

Yes. The partner-built Zoom plugin in Anthropic's knowledge-work-plugins GitHub repository includes a Video SDK example for Windows titled "Live Transcription". It contains C++ code for real-time speech-to-text transcription and lives at `partner-built/zoom-plugin/skills/video-sdk/windows/examples/transcription.md`.

That example also points to an official sample: `VSDK_TranscriptionAndTranslation`, found in Zoom's videosdk-windows-rawdata-sample repository at github.com/zoom/videosdk-windows-rawdata-sample. You can read the plugin's code for a `TranscriptionManager` class and then consult the official sample in Zoom's own repository.